**Q: How does my web app find out that a Zoom Video SDK session dropped or is trying to reconnect?**

Listen to the client's `connection-change` event, whose payload has a `state` and a `reason`. The web Zoom Video SDK example in the Zoom plugin, a partner-built Claude plugin in Anthropic's knowledge-work-plugins repository, handles two states. On `'Closed'`, it logs the reason for the disconnect and calls `cleanup()`, the example's own function for releasing resources. On `'Reconnecting'`, it only logs the attempt along with its reason and does not clean up.

```javascript
client.on('connection-change', (payload) => {
  if (payload.state === 'Closed') {
    console.log('Disconnected. Reason:', payload.reason);
    cleanup();
  }
  if (payload.state === 'Reconnecting') {
    console.log('Reconnecting...', payload.reason);
  }
});
```